**Q: My Managed Agents prototype needs an inventory MCP server that lives only on our internal network. I figured tunnels were switched on for every API account, so can I just start?**

Not yet, because you have to request access first. For apps and agents built with the Messages API or Claude Managed Agents, the matching product is MCP tunnels on Claude Platform, and the feature is in research preview there.

An MCP tunnel gives Claude a path to a private Model Context Protocol (MCP) server such as your inventory server, and its connections start inside your network. The Claude Enterprise version of MCP tunnels serves a different audience, namely organization members who work in claude.ai, so it isn't the one for your agent.